Rule 206(4)-1(a), part of the Marketing Rule, contains seven general prohibitions, which the Claude for Financial Advisors SEC compliance checklist (rules as of July 2026) lists as content to flag. The first covers an untrue statement of a material fact, or omission of a material fact necessary to make the statement not misleading. The second covers a material statement of fact the adviser has no reasonable basis to believe it can substantiate upon SEC demand. The third covers information reasonably likely to cause an untrue or misleading implication or inference about a material fact.